An essay-feedback tool for high-school teachers must keep scoring above a certain mark on its eval, and the developer wants the lowest Claude API cost that still does so. He has no idea where among the model and effort combinations to look.

The shape of the grid answers that. With model tier on one axis and effort on the other, quality rises, weakly, along both. The cells that clear a quality floor therefore form an upper-right region. Cost rises with effort within each tier's row, so the cheapest acceptable cell sits near that region's lower-left boundary.

He writes the floor down before running anything, so that it is pre-registered. Then he runs a staircase walk: a monotone path from the top-left corner that follows this boundary. One caution applies when he compares results: measured cost bands of different tiers can overlap.